# On-call runbook: alerts from the Security posture collector

The collector reads security control results through the Compliance API with `GET /v1/compliance/organizations/{organization_id}/security_posture`. Error bodies follow the usual Compliance API shape, so begin with the HTTP status, `error.type` and `error.message`.

**400 `invalid_request_error`.** Read `error.message`, which names the fix. Three things trigger it: an absent or invalid `anthropic-version` header, any query parameter on the URL, or a parent organization for which the Compliance API is not enabled.

**401 `authentication_error`.** No key arrived, the key is not recognized, or it is neither a Compliance Access Key nor an Admin API key. Put a valid Compliance Access Key in `x-api-key`.

**403 `permission_error`.** The key may not call this endpoint, usually because it holds neither `read:compliance_org_data` nor `read:org_audit`. Switch to a key with one of them. A key limited to `read:compliance_user_data` is refused here too.

**404 `not_found_error`.** The body will not tell you why. It is identical for every cause, and identical to what a nonexistent path returns, so check the URL spelling as well. Hold off on retrying, and do not record the organization as having no failed controls.

**429 `rate_limit_error`.** Pause for `retry-after`. Two limits can cause it, the shared Compliance API limit and a lower one for this endpoint; `error.message` identifies which ran out.

**503 `overloaded_error`.** Look at `error.details.error_code`:

| `error_code` | Meaning | Action |
| --- | --- | --- |
| `posture_evaluation_failed` | The result could not be produced. | Wait for `retry-after`, then retry. If one organization keeps hitting it on later runs, contact Anthropic support once. |
| none | Temporary failure | Retry with exponential backoff. |

**504 `timeout_error`.** This is also temporary, and it gets exponential backoff.